Every month, an operations analyst at a publishing house updates a hand-kept list showing when each of the team's Anthropic-assigned MCP (Model Context Protocol) routes was set up and which ones have been retired. The dates come from chat history and are often off.

The Claude API's Tunnels API records both moments on the `BetaTunnel` object, which represents an MCP tunnel and is what `POST /v1/tunnels` returns. The `created_at` field is an RFC 3339 datetime string for when the tunnel was created. The `archived_at` field is an RFC 3339 datetime string for when it was archived, or null if it is not archived. RFC 3339 is a timestamp format that looks like `2019-12-27T18:11:19.117Z`.

The analyst's report can treat a null `archived_at` as "not archived". The Tunnels API is in research preview, requires `anthropic-beta: mcp-tunnels-2026-06-22`, and may change without a deprecation period.